**The first months of Anthropic's TypeScript AWS package**

Anthropic's TypeScript SDK repository, `anthropic-sdk-typescript`, contains a package dedicated to AWS under `packages/aws-sdk`. It carries its own version numbers, and its first releases arrived between April and June 2026.

Version 0.2.0, dated 2026-04-01, prepared the AWS package. The client itself came in the next feature release: 0.3.0, on 2026-05-11, added an AWS client for Claude Platform on AWS. A TypeScript developer who wants that client therefore looks for 0.3.0 or a later number.

Three releases followed in June 2026. On 2026-06-05, version 0.4.0 made two changes. It gave the client support for middleware, and on the API side it marked the Claude Opus 4.1 model as deprecated.

Streaming was the subject of version 0.5.0, released on 2026-06-18. While a response is streamed, the JSON input of a tool call can be incomplete, and this release changed the package so that such partial tool JSON input was parsed lazily.

The month closed with version 0.6.0 on 2026-06-30, whose one feature was labelled as a Bedrock change. It passed the client's logger on to the AWS credential provider chain.

| Version | Date | What it brought |
|---|---|---|
| 0.2.0 | 2026-04-01 | AWS package prepared |
| 0.3.0 | 2026-05-11 | Client for Claude Platform on AWS |
| 0.4.0 | 2026-06-05 | Middleware; Claude Opus 4.1 deprecated |
| 0.5.0 | 2026-06-18 | Lazy parsing of partial tool JSON in streams |
| 0.6.0 | 2026-06-30 | Logger passed to the AWS credential provider chain (Bedrock) |